**Our initiation report came out at 28 pages and about 9,000 words. My understanding is that the initiating-coverage skill shouldn't hand that over as finished. Correct?**

Correct. Step 7 of Task 5 in the initiating-coverage skill (equity-research plugin, anthropics/financial-services) is a quality checklist, and it opens with length. The report must be 30-50 pages and 10,000-15,000 words, with 25-35 embedded charts and 12-20 tables. Your draft misses both the page and word minimums. The skill's instruction to Claude reads: "IF ANY ITEM FAILS, DO NOT DELIVER. Fix before proceeding." That rule covers every item on the checklist, including those unrelated to length.